`slack_workspace_id` is the required string query parameter of the beta Claude Tag List Slack Channels endpoint in the Claude API. It selects the Slack workspace whose channels are listed. The value is Slack's own identifier for the workspace, the one that appears in a channel object's `slack.workspace_id` field, such as `T0123ABCD`. The `id` of the workspace object is a different value and is not what this parameter takes.

```bash
curl -G https://api.anthropic.com/v1/organizations/claude_tag/slack_channels \
    -H 'anthropic-version: 2026-10-21' \
    -H 'anthropic-beta: experimental-claude-tag-2026-10-21' \
    -H "Authorization: Bearer $ANTHROPIC_API_KEY" \
    -d 'slack_workspace_id=T0123ABCD'
```